**We rotated our MCP server's OAuth client secret. I exported the new one as `MCP_CLIENT_SECRET` and ran `claude mcp login`, but Claude Code didn't pick it up. Why?**

The client secret can be set only at the moment you add the server. Authenticating with `claude mcp login` or from `/mcp` uses the secret Claude Code already stored; it neither prompts for a new one nor reads `MCP_CLIENT_SECRET`. To change the secret, or to add one you skipped earlier, remove the server and add it back with `--client-secret`, keeping the same `--scope` as before:

```bash
claude mcp remove my-server
claude mcp add --transport http \
  --client-id your-client-id --client-secret --callback-port 8080 \
  my-server https://mcp.example.com/mcp
```

Include your original `--scope` value in the second command if you passed one.